Forty virtual machines are being resized by a cloud cost assistant when the administrator clicks Cancel. The developer's handler writes a failure notice into the chat history and considers the matter closed, yet machines keep changing size.

On the Claude API, cancelling an async tool call, one whose work carries on after a `running` result, takes two separate actions. The application halts the resize job in its own code, because nothing placed in `messages` can do that. It also ends the call with a `failed` result, unless it can still send the real outcome. That result has a single effect: Claude learns that the call is over.

```json
{
  "type": "tool_result",
  "tool_use_id": "toolu_01",
  "content": "Job 31: 18 of 40 machines resized. This tool call was stopped before it finished. Its outcome is unknown.",
  "status": "failed"
}
```

The same two actions apply when the process shuts down.